**Interns start Monday. I thought Console Workspaces were just folders for API keys, so can they limit what a group spends or who gets in?**

Workspaces do more than organize keys. When Anthropic added them to the Developer Console on September 10, 2024, they allowed you to set custom spend limits or rate limits and to control access with user roles. For your interns, a Workspace with a custom spend limit addresses the budget, a custom rate limit constrains their rate of Claude API use, and user roles govern access. The folder-like side you had in mind, grouping API keys, was part of the same release, as was tracking usage by project.